`policy-monitor` is a skill in the privacy-legal plugin, also called the Privacy Counsel Plugin, in Anthropic's GitHub repository anthropics/claude-for-legal. Its job is to keep a company's privacy policy current with what the company actually does. The skill works in two modes. One is a weekly sweep of saved privacy impact assessments (PIAs), data processing agreement (DPA) reviews and triage results, looking for policy drift. The other is a direct query, in which the user describes a proposed new practice and the skill checks it against the policy.